Claude's Microsoft 365 connector, which searches SharePoint, OneDrive, Outlook, and Teams, can return results that are partial or miss what you expected. Four adjustments to the request address this. Be more specific about what you need, specify locations and date ranges, use exact phrases from the content, and break a complex request into simpler questions.